Tomasz administers a Docker host that runs an Agent SDK application. His team has decided that the agent's system calls should stop going straight to the host kernel, and he needs the steps. gVisor, which intercepts system calls in userspace, plugs into Docker as a runtime named `runsc`.

He first installs the `runsc` runtime. Next he registers it in the daemon configuration at `/etc/docker/daemon.json`:

```json
{
  "runtimes": {
    "runsc": {
      "path": "/usr/local/bin/runsc"
    }
  }
}
```

Finally he selects that runtime when he starts the container:

```bash
docker run --runtime=runsc agent-image
```

Here `agent-image` is the image that holds the agent, which can be Claude Code or an Agent SDK application. The name passed to `--runtime` matches the key under `runtimes` in the daemon file.